**Q: `stop_reason: "pause_turn"` during a Claude web search. Start over?**

No restart is needed. That stop reason means the Claude API paused a long-running web search turn, and the turn can continue. Make a new request that includes the paused assistant message, with its content unchanged.

Check one thing first: whether the request enables Resumable Messages, which are in beta. If it does, continue the `pause_turn` response with its resumption token. A continuation request that enables Resumable Messages and carries no token can return a 400 error.

The token also changes how searches are capped. When you resume with a resumption token, the web search tool's `max_uses` limit applies to each request, so the whole turn can run more searches than `max_uses`.